Session transcripts, session metadata, user preferences, chats with their messages, files, and projects all sit behind a single permission in Claude's Compliance API. Whoever holds a key with that permission can see all chats, files, projects, and session transcripts across the organizations the key covers, even material that the primary owner never viewed. A Claude Enterprise organization grants it by selecting `read:compliance_user_data` when creating a Compliance Access Key.